An open-source maintainer wants to know how sure a scan is about a serious-looking bug in her parsing library before she spends a weekend on it. In the Claude Security plugin for Claude Code, that uncertainty belongs in the `confidence` field, separate from severity. It is one word: `low`, `medium` or `high`. The plugin's `report-spec.md` shows it in each finding's heading:

```markdown
### F1 — <title> (HIGH, confidence medium)
```

The vote of the verification panel, which checks each finding, clamps the word. Only a unanimous panel earns `high`, and the workflow has already lowered any other `high` before the report is written. If the report writer raises it, `render_report.py`, the script that generates the machine-readable companion files, lowers it again. A `high` in her results means the panel was unanimous.